`work_queue_stats` is the `type` of the object that `GET /v1/environments/{environment_id}/work/stats` returns for a self-hosted Claude Managed Agents environment (beta). It describes the work queue in four fields:

```json
{
  "type": "work_queue_stats",
  "depth": 0,
  "pending": 0,
  "oldest_queued_at": null,
  "workers_polling": 0
}
```

The SDK method is `client.beta.environments.work.stats()` in Python, TypeScript and Ruby, `client.Beta.Environments.Work.Stats()` in Go and C#, `client.beta().environments().work().stats()` in Java and Rust, and `$client->beta->environments->work->stats()` in PHP. From the CLI, run `ant beta:environments:work stats`.